# The List Telemetry Destinations endpoint of the Claude API

An organization on the Claude API can hold telemetry destinations, the objects that belong to its OpenTelemetry export setup. To see them, call `GET /v1/organizations/telemetry_destinations`, one of the beta organization endpoints in the Claude API reference. The endpoint returns the organization's destinations with the newest first, and it can optionally narrow the result to destinations that cover particular workspaces.

## Request headers

Besides authentication, the endpoint accepts two headers, and both are optional: `anthropic-version`, a string, and `anthropic-beta`, an array of AnthropicBeta values.

## Shape of the response

The response body has two top-level fields. `data` is an array of BetaTelemetryDestination objects, the destinations on the current page. `next_page` is either a string cursor for the following page or null.

The reference's example response, with placeholder values, shows what one destination looks like:

```json
{
  "id": "id",
  "created_at": "2019-12-27T18:11:19.117Z",
  "delivery_health": {
    "traces": {
      "last_error": "last_error",
      "last_error_at": "2019-12-27T18:11:19.117Z",
      "last_success_at": "2019-12-27T18:11:19.117Z"
    }
  },
  "display_name": "display_name",
  "endpoint_url": "endpoint_url",
  "header_names": ["string"],
  "state": { "type": "enabled" },
  "traces": {
    "content_mode": "metadata_only",
    "enabled": true,
    "endpoint_url": "endpoint_url",
    "max_content_bytes": 0
  },
  "type": "telemetry_destination",
  "updated_at": "2019-12-27T18:11:19.117Z",
  "workspaces": { "type": "all" }
}
```

Two objects in this example carry the name `traces`, and they are easy to confuse. The top-level `traces` object holds `content_mode`, `enabled`, `endpoint_url` and `max_content_bytes`. The one nested inside `delivery_health` holds `last_error`, `last_error_at` and `last_success_at`. An `endpoint_url` field also appears twice, once on the destination itself and once inside the top-level `traces` object, so code that reads it should use the full path to the one it means.